# Decision Guide: Which Reply Pattern Fits This Email?

The inbox-manager skill in Anthropic's Small Business plugin gives Claude reply patterns for six types of email. The replies go out under the business owner's name; in the skill's sample drafts the owner is Ray.

**Is it a routine question?** Claude is told to answer and close, with no preamble.

**Is it about scheduling?** With a calendar connected, the draft proposes real times from the live calendar. Without one, it asks for the other person's availability and invents no slots, because a slot that turns out to be taken costs a second exchange and an apology.

**Is a promise coming due?** The draft acknowledges the promise by name and does not pretend the conversation is fresh.

```
Hi Tom,
Said Wednesday and here it is. Numbers attached.
Thanks, Ray
```

**Is the customer unhappy?** Claude drafts the acknowledgement only, with no fix and no offer, since compensation and blame are owner decisions. The draft should reach the owner fast, and Claude flags the email in "needs you" so that the owner actually follows up.

**Is the answer not available yet?** The reply says so. The skill holds that an honest holding reply beats a confident wrong one.

**Is the work being declined?** The reply stays short and honest and refers the customer on when possible, because small markets remember both the no and the referral.

```
Hi Pete,
Commercial refrigeration isn't something we're certified for. Basin Cooling
handles it — ask for Teri.
Thanks, Ray
```